The `view` command of `text_editor_code_execution`, the file sub-tool of the Claude API's code execution tool, lets Claude read a file in the sandbox. Its input names the path:

```json
{"command": "view", "path": "config.json"}
```

A `text_editor_code_execution_view_result` comes back with five fields: `file_type` (for example `"text"`), `content` with the file's contents, and the line figures `num_lines`, `start_line`, and `total_lines`. Viewing a path that doesn't exist yields the `file_not_found` error code.